**Refresh token reuse in Linked billing**

Refresh token reuse can terminate a customer's Linked billing connection (Claude Platform OAuth, beta). If the app's back end presents a refresh token again more than 30 seconds after its first use, the connection ends and the customer isn't emailed. Two other developer actions are just as quiet: taking the test user who approved the connection off the app's **Test users** list ends that connection, and deleting the app ends all of its connections at once.